**Q: How does the meeting extractor in the Claude Agent SDK email agent demo avoid printing "Date: undefined" when Claude doesn't find a date?**

The Meeting Request Extractor listener (TypeScript) builds its notification from an array of lines and removes the empty ones. Here `details` is the structured result of the model call, in which `title`, `date`, `time` and `location` are optional:

```typescript
const meetingInfo = [
  `📅 Meeting: ${details.title || "Untitled"}`,
  details.date && `Date: ${details.date}`,
  details.time && `Time: ${details.time}`,
  details.location && `Location: ${details.location}`
]
  .filter(Boolean)
  .join("\n");
```

Each `&&` expression yields a falsy value when its field is missing, and `.filter(Boolean)` drops it before `.join("\n")` puts the rest on separate lines. The first line always appears, with "Untitled" standing in for a missing title.